`claude-fable-5-2` is the model ID for Claude Fable 5.2 on the Claude API, and several cloud platforms use the identical string. Microsoft Foundry is one of them. Claude Models on Google Cloud is another, in both of its versions: the Google managed one and the Anthropic managed one. Across these four platforms, the identifier that names Claude Fable 5.2 has no platform-specific prefix or suffix.